**`tool_configs` (browser toolset, Anthropic Python SDK)**

`tool_configs` is an option of `browser_toolset_20260801`, the toolset that declares browser tools such as `navigate` and `left_click` in a single `tools[]` entry and is used through `client.beta.messages`. The option sets other fields of that entry, `cache_control` being one example. When it is left unset, no such fields are sent. It is distinct from `configs`, which turns individual browser tools on or off.

```py
# MyBrowser is your subclass of BetaAbstractBrowserToolset20260801
browser = MyBrowser(backend, tool_configs={"cache_control": {"type": "ephemeral"}})
```